A user may start an SSH remote session on a Linux host with **Worktree** on, in Claude Desktop 18.57950.1 or later, and find that the host's folder-creating hook never ran. Several setups produce that result, among others: a device configured through the Enterprise Admin Console, the Claude API as inference provider, or a Claude apps gateway that supplies `code` settings to Code sessions. The hook's origin matters as well, since one defined in the project's `.claude/settings.json` is skipped. In each of these situations, Claude Desktop leaves the `WorktreeCreate` hook unrun.